To keep a rule from being picked once its outcome is visible, the order of writing and reading matters. When many speed changes to a Claude API workload are compared on an eval, the rules and the plan go on record ahead of the first comparison. One stage's numbers are logged before anyone looks at the following stage's, and any later edit to a rule appears with its reason next to it. This discipline is how a measured latency search handles its report file.